**What scope does a federated workload need for MCP tunnels?**

*Automating tunnel creation and token rotation with Workload Identity Federation. Also, the scope field was locked when I made a rule from the Console's tunnel dialog. Bug?*

The scope is `workspace:manage_tunnels`, set as the federation rule's `oauth_scope`. It opens the MCP tunnels API, so the minted token can:

- create, list, get, and archive tunnels
- register and archive CA certificates
- reveal and rotate the tunnel token

The locked field is expected behavior. When you create a rule from the Claude Console's create-tunnel modal, the modal locks the scope to `workspace:manage_tunnels`.